**Getting a per-tool setting to take effect on an MCP tool**

Copy the tool's name from the AgentCore Gateway's tool list, character for character, when writing a setting for a single MCP tool. Claude Managed Agents on Amazon Bedrock, available in beta, applies a `configs` entry only on an exact match. An entry with any other name is visible when you read the agent, but the tool ignores it and follows the toolset's `default_config`, known as `defaultConfig` in Java and PHP and `DefaultConfig` in C# and Go.